**Where "No active alerts for this state." comes from**

When a US state has no weather alerts in effect, the C# weather server from the Model Context Protocol (MCP) server-building tutorial (docs version 2026-07-28) answers with the text "No active alerts for this state." The check behind that reply is an empty `features` array in the National Weather Service alerts JSON. The method that performs it is the `GetAlerts` tool.

```csharp
var jsonElement = jsonDocument.RootElement;
var alerts = jsonElement.GetProperty("features").EnumerateArray();

if (!alerts.Any())
{
    return "No active alerts for this state.";
}
```

The variable `jsonDocument` holds the parsed API response.